**`IdentityTokenConfig`, `.identity_token()` and their siblings**

`IdentityTokenConfig` in Java and `.identity_token()` in Rust are the Anthropic SDK options through which an AWS STS token enters Claude API Workload Identity Federation. The remaining SDKs use their own names: `identity_token_provider` in Python, `identityTokenProvider` in TypeScript, `identityProvider` in PHP, `IdentityTokenProvider` in C#, and `option.WithFederationTokenProvider()` in Go. Where the option takes a token provider, the SDK goes back to STS on each refresh.